Even "how do I reset my router?" triggers a pause in an internet provider's support bot. The bot runs Claude Sonnet 5 with a sprawling system prompt of plans and troubleshooting trees, and logs show thinking blocks on many easy questions. The team still wants reasoning on tricky faults.

Adaptive thinking is on by default on Claude Sonnet 5, and its triggering can be steered through the prompt. Large or complex system prompts can make thinking blocks appear more often than wanted. Guidance like this steers it down:

```text
Thinking adds latency and should only be used when it will meaningfully improve answer quality, typically for problems that require multistep reasoning. When in doubt, respond directly.
```

The team should then measure how the change affects performance, checking answer quality on hard tickets as well as speed on easy ones.